**`#(type=="text")` in an `ant` transform**

`#(type=="text")` is the part of a GJSON path that selects a content block by its type. It matters on `ant messages create`, the Anthropic CLI command for sending a message, because the first block of the response can be a thinking block, as with `claude-opus-5-6` here. `--transform` applies the path, and `-r` (`--raw-output`) prints the string unquoted.

```sh
ant messages create --model claude-opus-5-6 --max-tokens 1024 \
  --message '{role: user, content: [{type: text, text: "Name three uses of YAML."}]}' \
  --transform 'content.#(type=="text").text' -r
```